**When passive data isn't enough**

Marcus builds software for a veterinary clinic. He wants Claude to book appointments and to search open slots by whichever date and animal type a pet owner mentions. He considered exposing the calendar as readable data that the application loads, but he isn't sure that covers booking.

It doesn't. In the Model Context Protocol (MCP), a resource is data the host reads, while a tool is something Claude decides to call. The resources and prompts reference in Anthropic's `build-mcp-server` skill says a tool is better than a resource when the operation has side effects, when the result depends on parameters Claude chooses, or when Claude rather than the host UI should decide when to pull the data in.

Booking has a side effect, and the slot search depends on parameters Claude picks. Marcus should make both tools.